Users still on Claude's legacy memory experience, the older version of memory from chats, can bring in memories from another AI provider unless they are on an Enterprise plan, where imports aren't currently available. They can start from settings by opening Settings > Your Claude, or Settings > Capabilities in the older layout, finding the Memory section, and selecting "Import". Alternatively, the home screen offers a "Get started" button on a card titled "Import memory to Claude".